Top-level changes to the final `Message` object come late in a Claude Messages API stream, after the series of content blocks, in one or more `message_delta` events. Before those blocks, the stream opens by sending a `Message` object with empty `content`, and that opening event is `message_start`. The last step of the flow is a final event named `message_stop`.